Allow entries in a Claude Tag Bundle start narrow: by default they permit only `GET`, `HEAD`, and `OPTIONS` requests on port 443. If the channel's environment (Claude's sandbox) already allows the host, adding one can take access away, for example by breaking client certificates or refusing `POST` requests. List every method or port that must keep working in the entry's match fields. The Claude Tag API that creates these domain entries is in beta for Claude Enterprise organizations.